After setting up `--hold-idle-file` (Claude Code v2.1.311 or newer) to keep idle sessions while their leftover processes run, confirm it in the self-hosted runner's log. Wait until a session reaches its idle limit and search for `idle release held`. When that text is absent, the startup output explains the configuration: it lists the hold file and cap, or says why no hold applies, in the `leftover-hold=` field of the `watchdog config` line. Self-hosted environments are a public beta available on Team and Enterprise plans.